# Worked example: Claude Desktop for a company with Okta and no MDM

A software company wants its research and support teams to have different model allowlists in Claude Desktop. It has no mobile device management (MDM) system. With MDM and only two groups, pushing profiles would be the simpler answer, as most MDMs distribute by role. Lacking MDM, the company uses a bootstrap server, a self-hosted HTTPS endpoint that returns each user's configuration as JSON.

**Authentication mode and hosting.** The administrators first choose how the app authenticates. They then place the endpoint on the corporate intranet and keep it off the public internet, because a poorly protected endpoint would expose inference credentials to whoever finds the URL. Managed devices can reach the intranet, which is enough.

**Identifying callers.** For Okta, the stable per-user claim is `uid` or `sub`, and membership arrives in `groups` once a custom claim rule is defined. A company on Microsoft Entra ID would read `oid` (directory object ID) together with `roles` or `groups`; a generic OIDC provider supplies `sub` and its own group claim. The server authenticates and authorizes each caller, then returns a profile whose `inferenceModels` depends on the group: `["claude-opus-5", "claude-sonnet-5"]` for research and `["claude-sonnet-5"]` for support.

**Pointing devices at the server.** Every employee receives a small JSON file:

```json
{ "bootstrapUrl": "https://YOUR_BOOTSTRAP_HOST/config" }
```

Where a separate identity provider is used, the file also contains `bootstrapOidc`. Employees load it from **Developer → Configure Third-Party Inference… → Import configuration**. They remain able to alter or remove these keys, so the import by itself does not bind a device to the server's configuration.

**Testing.** An administrator opens Claude Desktop on a test device and signs in when asked.